**`git reset --hard` only touches my local clone, so Claude Opus 4.6 shouldn't need to ask first, right?**

Anthropic's sample prompt for balancing autonomy and safety on Claude Opus 4.6 says otherwise. It lists `git reset --hard` among hard-to-reverse operations, next to `git push --force` and amending published commits, and all three warrant the user's confirmation. A separate group covers destructive operations: `rm -rf`, dropping database tables, and deleting files or branches. Those need confirmation too. The local actions that the prompt encourages Claude to take freely are the ones that are also reversible, such as editing files or running tests. These are the two lines to include in your prompt:

```text
- Destructive operations: deleting files or branches, dropping database tables, rm -rf
- Hard to reverse operations: git push --force, git reset --hard, amending published commits
```